**Q: Fable 5.2 to Fable 5.1 is the same family, so the thinking carries over, right?**

It doesn't. Thinking blocks (the reasoning Claude returned on earlier turns) from Claude Fable 5.2 and Claude Mythos 5.2 are readable by three models: Claude Fable 5.2, Claude Mythos 5.2, and Claude Opus 5.6. Claude Fable 5.1, Mythos 5.1, Opus 5.5, Sonnet 5.6, Sonnet 5.5, and Haiku 5.5 can't read them. Under preserved thinking, the request to Claude Fable 5.1 still goes through without an error from those blocks: the API drops them for that request, unbilled, and the model answers without that reasoning. Fable 5.2 and Mythos 5.2 blocks also work only in the account that produced them or a linked one.